A shared conversation store, a single place where a service saves chats for several customers, needs care when it holds Claude Haiku 5.5 conversations. Those conversations can include thinking blocks, the model's reasoning content, which work only in the account that produced them or in a linked account. When replaying a stored conversation through the Messages API, send it through the account that originally produced it. Sending it from another account causes the API to drop the blocks while the request succeeds.